`<name>.before.<ext>` is the pre-edit copy of a file that was changed for a non-baseline variant (`v1`, `v2`, ...) of a Claude app eval in the claude-api skill. Its partner, `<name>.<ext>`, is the copy after the edit. Every edited file gets its own pair, and both copies are dropped into the variant directory. For an edited file called `prompt.txt` in variant `v1`, the pair is:

```text
v1/prompt.before.txt
v1/prompt.txt
```

Without the pairs, the report has no cumulative vs-baseline diff.